**Q: Surely the cost report is just the usage report multiplied by prices? I'd like to drop one of the two calls.**

They aren't mirror images, so dropping either one can lose data. In the legacy Usage and Cost API for Claude Console organizations, each endpoint has something that the other lacks:

| Item | `/v1/organizations/usage_report/messages` | `/v1/organizations/cost_report` |
| --- | --- | --- |
| Code execution | Not included | Included |
| Priority Tier | Usage is tracked here | Costs not included |

Priority Tier costs are missing from the cost endpoint because they use a different billing model, so you track Priority Tier through the usage endpoint. Code execution goes the opposite way and shows up only as a cost. An organization that uses both needs both calls.